Hannah just took over endpoint administration at a publishing house. She has been told to enforce Claude Code policy and worries that picking a distribution channel also locks her into a particular set of options.

Claude Code managed settings can reach a machine in four ways:

1. Server-managed settings
2. MDM or OS-level policy
3. A `managed-settings.json` file
4. The Windows `HKCU` registry

All four carry the same policy keys as a `settings.json` file, so the Claude Code settings reference applies whichever one Hannah picks. She can choose based on how her devices are managed.

There is one qualification. A few keys are tied to particular sources, among them `policyHelper` and `forceLoginGatewayUrl`. The Scope line of each entry in the settings reference says which sources can set that key, so Hannah reads it before relying on one.